# Converting a compaction threshold that is too low

Suppose an agent was configured to compact its conversation at 30,000 tokens, using the tool runner's client-side option. Compaction replaces a long conversation with a summary. In the TypeScript and Ruby SDK versions for Claude API version `2026-10-21`, that client-side option is removed, and the summary is produced inside the API instead of through an extra client request.

**Step 1: map the old setting.**

| Old setting | New location |
|---|---|
| `contextTokenThreshold` (TypeScript) | `value` of the `input_tokens` trigger |
| `context_token_threshold` (Ruby) | `value` of the `:input_tokens` trigger |

**Step 2: check the number.** The trigger threshold must be at least 50,000 tokens, so 30,000 cannot be copied across. The nearest allowed value is 50,000.

**Step 3: write the configuration.** Both languages send the `compact-2026-01-12` beta along with a `compact_20260112` edit.

```typescript
const runner = client.beta.messages.toolRunner({
  // ...
  betas: ["compact-2026-01-12"],
  context_management: {
    edits: [{ type: "compact_20260112", trigger: { type: "input_tokens", value: 50_000 } }]
  }
});
```

```ruby
runner = client.beta.messages.tool_runner(
  # ...
  betas: ["compact-2026-01-12"],
  context_management: {
    edits: [{type: :compact_20260112, trigger: {type: :input_tokens, value: 50_000}}]
  }
)
```

An old threshold of 100,000 would need no adjustment and would go into `value` unchanged.

**Step 4: review the remaining options.** In addition to its trigger, server-side compaction offers `pause_after_compaction` and custom `instructions`. The configuration above sets neither of them.